# API keys and sensitive actions in the Claude Admin API

In a Claude Console organization, certain Admin API requests count as sensitive actions. The label covers requests that can change who has access, weaken the organization's protections, or move its data. Inviting someone with `POST /v1/organizations/invites` and replacing the IP allowlist with `POST /v1/organizations/ip_allowlist` are two examples.

The intended credential for such requests is an access token with the `org:admin` scope. A token is short-lived, which limits the harm if it leaks. API keys are treated differently: by default, no type of API key can perform a sensitive action.

An admin can relax this default with an exception. Two situations call for it. One is a tool that has no way to send an access token. The other is an automated job that has to manage admins, meaning it invites admins, gives members the admin role, or changes or removes admins.

The exception is a single Claude Console setting named **Allow API keys to perform sensitive actions**, found on the Security page at https://platform.claude.com/settings/security. Its cost is that it applies to whoever holds a key. Someone who finds a leaked key can perform the sensitive actions just as the organization's own scripts can. The setting is therefore meant to last only as long as the need does, and an admin should turn it off once nothing depends on it.